**Two shortcuts that don't end MCP access at once**

Removing the vault looks like a fast way to cut an agent off, but live sessions go on calling the MCP server, using some other credential or no credential. Revoking tokens looks equally fast, yet a revoked token may be usable up to its expiry, and a session's token is reused by self-hosted Claude Managed Agents servers until close to that point, never beyond an hour. The session can miss authorization server changes in that window. Under workload authorization grants (beta), keep the `wag` credential and vault where they are.